Six months after issuance is the default date for refreshing a legal hold, though it is adjusted to suit each matter. That refresh date is recorded together with whether the hold was issued at all and, when it was, its date, its scope and the names of its custodians. Collecting these details is the job of the legal hold step in `/matter-intake`, the intake skill of the litigation-legal plugin in the anthropics/claude-for-legal repository.